The `commands` field in the `plugin.json` of enterprise-devops, the sample Claude Code plugin in the plugin-structure skill's advanced example (plugin-dev plugin, anthropics/claude-plugins-official), is an array with one entry for each command subdirectory. The commands themselves are Markdown files: `commands/ci/` holds build.md, test.md and deploy.md, `commands/monitoring/` holds status.md and logs.md, and `commands/admin/` holds configure.md and manage.md.

```json
"commands": [
  "./commands/ci",
  "./commands/monitoring",
  "./commands/admin"
]
```